ZoomInfo's connector, listed in the Claude marketplace, brings the company's verified B2B (business-to-business) intelligence on companies and professionals into conversations with Claude. Its listing names four jobs for it: finding prospects, researching accounts, enriching buyers with verified B2B data, and acting on intent signals. The word "verified" is ZoomInfo's own description of its data.